Someone inspecting the metadata of a PNG that Claude generated with the code execution tool on the Claude API learns three things. The issuer is Anthropic, a timestamp is present, and the recorded action reads "Claude provided this file at the request of a user and may have created or modified the file contents." The inspector finds no trace of the developer, the developer's organization, or the request. This cryptographically signed manifest, present on supported media downloaded through the Files API, is the file's C2PA Content Credential.